`amountBetween` is the range filter in TRES Finance ledger URLs, as defined by the tres-ledger-link skill of the TRES Finance plugin for Claude Code. Its format is `<min>,<max>`. Either side may be left empty, but the single comma is required.

```
amountBetween=100,500
amountBetween=100,
amountBetween=,500
```

The first line is a range, the second means at least 100, and the third means at most 500. The parameter `amountAsset`, which takes a single asset ID, is paired with it.